Half of the six Opus versions that get automatic conversation summaries on Microsoft Foundry (hosted on Anthropic) drop away on the other hosting variant. Claude Opus 4.6, 4.7 and 5.6 are the versions that go missing, while Claude Opus 4.8, 5 and 5.5 appear on both. A higher version number is therefore no guarantee of being listed. The shorter Opus lineup is the one for threshold compaction (Messages API, beta) on Microsoft Foundry (hosted on Azure).